**Q: Claude Desktop, third-party cloud. Can I see Cowork usage per client?**

Yes, with Cowork usage tags, which Anthropic announced as a beta on December 8, 2026. A usage tag is a label that people fill in on their Cowork projects, and client is the example that Anthropic gives. Admins of organizations running Claude Desktop on a third-party cloud can then break down usage by those tags. The breakdown rests on the values that people enter on their projects, so a view by client comes from a client tag filled in on each Cowork project.